`trust proxy` is the setting that decides whether `req.ip` honours the `X-Forwarded-For` header; the header is honoured only if the setting is present:

```ts
app.set('trust proxy', N)
```

The abuse-protection reference of the `build-mcp-app` skill, in Anthropic's `mcp-server-dev` plugin, says that `N` should be the exact number of trusted hops in front of the MCP server. Its examples are `1` behind a single load balancer and `2` behind Cloudflare followed by an origin load balancer.